**Q: If the tabular-review skill pulls every clause into a spreadsheet, our lawyers can stop opening the contracts, right?**

No. The `tabular-review` skill in the corporate-legal plugin of Anthropic's claude-for-legal repository rejects that use in its own words: "This is not a tool that lets you skip reading; it's a tool that makes reading faster." It also says that it does not replace reading the documents and that it tells you where to look. The table supports this by giving each cell a source citation or a flagged state, so a lawyer can go to the cited passage. The summary states that verification is required and that every cell is a lead, not a finding.